**Adding a second namespace to a federated Claude API setup**

A team whose `inference` namespace already calls the Claude API through Workload Identity Federation may later run pods in a `batch` namespace that need access too. Loosening the existing `subject_prefix` to span both works against keeping the match narrow, and `system:serviceaccount:*` would admit the entire Kubernetes cluster. The recommended approach leaves the original untouched and creates two new resources for `batch`: a separate Anthropic service account (`svac_...`) and a separate federation rule (`fdrl_...`) that targets it.